The **Advanced** tab of the **Slack** page is where an Owner limits who can invoke Claude Tag, Claude's presence in Slack. To open that page, look under **Claude's access**, go to the **Channels** tab, and select the **Slack** row. The tab holds a restriction that varies by plan: **Restrict to your organization** on Team plans, which applies outside Slack Connect channels, and **Restrict to roles with Claude Tag access** on Enterprise plans.